**Deciding whether to discard a refused result**

Your client finishes a tool call for a workflow run (an execution of an agent-written workflow) in Claude Managed Agents (beta), sends the result, and gets a 400. In the Python SDK the refusal is caught as `anthropic.BadRequestError`. One possible cause is lateness: results for a thread the server already archived do nothing. Confirmations give no such warning, because a late one gets 200 without showing that the tool executed. To settle the refused result, look up the call's thread in the thread list and throw the result away when that thread is `terminated`.